An HVAC owner sees one technician ranked first and asks what that ranking rests on. He also expects an applicant to call and ask why.

The hiring-screener skill in Anthropic's small-business plugin tells Claude to find and quote, for each rubric criterion (a requirement from the job post), the application line that speaks to it. Its fair-screening reference shows the format:

```
Criterion: Commercial rooftop unit experience (weight 35)
Score: 3
Evidence: "Serviced 40+ rooftop package units across 6 retail sites,
          Carrier and Trane, 2021-2025" — Candidate 7, current role
```

Every candidate the owner sees comes with a score per criterion and the quote behind it. The reference states, "A score with no quoted evidence is an impression, not a screen." Showing the work lets him disagree specifically, makes the process explainable to a candidate, and keeps the ranking honest, since a score with nothing to quote is visible immediately.